**Q: I thought hooking up a customer-held bucket for Enterprise Frontier Safeguards meant setting `safeguards_storage` and nothing more. Am I leaving something out of the payload?**

Two things are missing. When you attach a customer's bucket to an already linked workspace (one tied to that customer's user profile) for Enterprise Frontier Safeguards (EFS), that single Claude Admin API request does all of the following:

- It sets `safeguards_storage` to the customer's bucket.
- It sets `transcripts_storage` to that same bucket.
- It turns off Anthropic Human Review.

Use a credential that can attach storage. This path doesn't apply to a workspace on Legacy zero data retention, where EFS can't be enabled. Should the request return `baa_confirmation_required`, create a new linked workspace in the Claude Console instead.